Visitors to a private aquarium scan a code beside each tank and read a blurb that Claude generated overnight. There is no chat box, so the developer reasons that the app is basically an internal job with a public display.

For the data retention exemption, that reasoning fails. The exemption, requested in the Enterprise Frontier Safeguards (EFS, in beta) application, lets an organization with Legacy zero data retention (Legacy ZDR) use supported Covered Models, the models that require data retention, under Legacy ZDR. The app isn't a promptable offering, meaning a product where outside people prompt the model and get open-ended responses. It is still a product for people outside the company, so it counts as **Customer use** and the exemption doesn't cover it. The developer should also know that once the app's organization gets **Customer use** in the Finish setup step, she can't undo that setting herself.